**Q: I'm new to all this. We use Answering Service Care, and a coworker mentioned they have a plugin in the Claude marketplace. What day-to-day work can I actually handle with it?**

Going by its listing in the Claude plugin marketplace on claude.com, the Answering Service Care plugin covers three kinds of routine work. You can check your Answering Service Care messages. You can set up follow-up To Dos, which is the term the listing uses for those items. You can also update the on-call details, meaning both who is on call and how that person is reached. These capabilities are as described in the marketplace listing for the plugin, which is made by the company Answering Service Care.